**Some speed levers would have suited our Claude API workload fine, but money or scope kept us from testing them. Are there accepted labels for that?**

Yes. The options table of a measured latency search (many changes weighed on an eval) marks such a lever "not tried" and gives one of these reasons:

- "not asked for"
- "out of budget"
- "needs an eval"
- "above your cost limit"

The last one needs more detail than the others. Include the price, and check where the cost limit per task came from. If it is the default and the user never named one, say that no extra cost was agreed. The measuring budget and the cost limit per task are separate decisions, so pick the reason that matches the one that blocked the lever.